2097152 bytes is the largest size at which Claude Code reads a `.mcp.json` file, the file that lists MCP servers. Anything bigger goes unread, and so does a `.mcp.json` that isn't a regular file. Both cases share a single message, so check the size and the file type when Claude Code prints `Can't read .mcp.json: it isn't a regular file or is larger than 2097152 bytes`.